**I'm hooking a chat bot up to Claude Code just for myself. Is it really a problem if I forward every message it receives?**

Yes. You're building a channel, an MCP server that pushes outside events into a Claude Code session, and a channel with no gate is a prompt injection vector. Whoever can reach its endpoint can place text in front of Claude, whether or not you meant the bot for them.

Any channel that listens to a chat platform or a public endpoint needs a real sender check, and the check has to run before the server emits anything. In practice, you compare the sender against an allowlist ahead of the `mcp.notification()` call and drop whatever doesn't match. Channels are in research preview; Team and Enterprise organizations must explicitly enable them.